**Platforms for message threads**

Message threads let a Messages API client send only new messages on each turn while the server briefly keeps the conversation. They are offered through the Messages API on four platforms:

- Claude API
- Claude Platform on AWS
- Claude Models on Google Cloud (Anthropic managed)
- Microsoft Foundry

The status is beta on each of the four, and requests need the `message-threads-2026-08-12` beta header.